**Separating teacher and student views of an ELA lesson's opening task**

A teacher needs directions for introducing an anchor text or shared writing prompt, or for reading it aloud, while students need the task as they will read it. When the launch happens entirely out loud, there is no student wording, so that value is set to null. The ELA mapping in Anthropic's `k12-lesson-plan-creation` skill keeps both views in one `lesson.json` entry with `teacher` and `student` fields, registered as `shared.anchor_task`:

```
{teacher: <how to introduce/read it aloud>, student: <the task as the student reads it,
  or null when the launch is purely oral>}
```